A developer's debugging agent clicks "Save" in a staging web app and nothing visible happens. Screenshots can't reveal whether a script threw an error or a request failed.

Claude Platform's browser use tool (`browser_toolset_20260801`) has two diagnostic members for this, and both are disabled by default. `read_console` returns the tab's console entries: log, warning, and error lines. `read_network` returns the tab's network requests with method, URL, status, MIME type, and timing. Enabling them takes a `configs` entry:

```json
{
  "type": "browser_toolset_20260801",
  "configs": {
    "read_console": { "enabled": true },
    "read_network": { "enabled": true }
  }
}
```

Both produce one line per entry and cover only what has accumulated since the last read, so the developer's executor needs to track what it has already returned. Each takes an optional `tab_id`, which defaults to the active tab.